A tooling enthusiast has loaded Claude Code with many tools and long instruction files. On a Fable model, he sees this notice and considers forcing a smaller size:

```text
Raised this conversation's auto-compact window
```

The auto-compact window is how full the context can get before Claude Code compacts. On current native 1M models (the Fable models, Sonnet 5 and later, Haiku 5.5, and Opus 4.7 and later) it defaults to 400K. When each request sends more than about 180K tokens of system prompt, tools, and instruction files, Claude Code raises the window for that conversation. Shrinking it is the wrong fix, because a smaller window can refill right after each compaction. He should use fewer tools or shorter instruction files instead. In a terminal session, running `/autocompact` shows the raised size.